# Turn by turn: how a recorded tool list follows a conversation

Consider a three-turn chat with `claude-opus-5-6` that uses the MCP connector (beta) to reach two remote MCP servers from the Messages API. Every request sends the `mcp-client-2026-11-21` beta header. The `mcp-client-2026-09-15` header handles tool lists the same way.

**Turn 1.** Neither `mcp_toolset` has a `tools` array, and the API asks both servers what they offer. The response therefore begins with two `mcp_tool_listing` blocks, one for each server asked. Each block names its server in `mcp_server_name` and records the returned tools in `tools`, such as `echo` with the description "Returns the text it receives."

**Between turns.** One server's owner removes a tool, which an MCP server is free to do at any moment. An unpinned list that changes can make the next request fail the prefix check on thinking blocks, producing a 400 error.

**Turn 2.** The application sends the turn 1 assistant message back unchanged, listing blocks included, and repeats the same beta header. The API uses the recorded lists instead of asking the servers again, so what Claude receives has not shifted.

**Turn 3.** Nothing more is needed as long as both conditions hold: assistant messages go back unchanged, and the header stays the same.

**The alternative.** The application could instead pin each list itself by copying a listing block's `tools` into the matching toolset:

```json
{"type": "mcp_toolset", "mcp_server_name": "example-mcp",
 "tools": [{"name": "echo", "description": "Returns the text it receives.",
   "input_schema": {"type": "object",
     "properties": {"text": {"type": "string"}}, "required": ["text"]}}]}
```

The API then skips asking that server for its tools.